**Q: Claude ran `cd services/api` in my Claude Code session. Will my MCP server's header script now look for relative paths in that folder?**

No. A `headersHelper` is the shell command Claude Code runs when connecting to an MCP server to generate request headers, and its working directory comes from the configuration that declares the server. Any relative path in the command resolves against that directory, whatever Claude does in Bash. A `cd` that Claude runs there leaves it where it was.

The `/cd` command differs slightly. It moves the helper's directory only for servers that run from the session's primary working directory, such as those passed with `--mcp-config`. To avoid depending on the directory at all, give the script as an absolute path or put it on `PATH`.